Having Claude operate a screen directly, by clicking, typing, and navigating, depends on operating system, app, and plan. The machine must run macOS or Windows, since Linux isn't supported, and Claude Desktop has to be open. The capability is available on Pro, Max, and Ultra plans. Team and Enterprise plans get it as a beta that an owner must turn on, and some such organizations lack it. In Claude Cowork, this feature is called computer use.